`open_questions` is a string field on the intake form contract in the claude-for-manufacturing plugin. It is drafted as email text that can be sent as is, not as a bullet list of field names. Two companion fields, `questions_sent_at` (a timestamp with zone) and `questions_sent_by` (a string), record when and by whom those questions went to the customer. They are required once Gate 1 of Chain 1 (RFQ to quote) is passed and are set when the estimator says they sent them. The stale clock starts there.